**The P-384 test page loads in my browser. Am I done?**

*Heard the Claude API certificates are moving to P-384 keys. Opened the test URL on my laptop, no errors.*

That only tells you about your browser. The test is to request `https://code.claude.com/docs`, a URL that uses P-384, with the same client, proxy, and TLS settings your application uses for Claude. Run it through that real path.

If the handshake fails with an error such as `wrong curve`, you have two fixes. The recommended one is to enable TLS 1.3, which the Claude API will require in the future. The other is to enable the P-384 curve, named `secp384r1`. Whichever you choose, leave your existing TLS versions and curves enabled, since turning them off can break connections.